**Filling in a "Prepare quote with" selector**

Customers of a 3D-printing shop upload a model file, then choose from a dropdown who prepares the quote: "Shop technician", "Instant estimator", or a new AI option that inspects the file and runs scripts. Since the option executes code, the developer typed "Claude Code Agent" as a draft label.

That draft cannot ship. The option is powered by Claude Managed Agents (beta), whose partner branding guidelines do not allow "Claude Code Agent" or "Claude Cowork Agent". The wording to use is "Claude Agent", which is allowed and is the preferred form for dropdown menus.

The finished list reads "Shop technician", "Instant estimator", "Claude Agent". The shorter "Claude" would not fit here, because it is allowed within a menu already labeled "Agents" and this one is labeled "Prepare quote with". Mentioning Claude at all is optional for the shop.